`@anthropic-ai/google-cloud-sdk`, the TypeScript package, sends user profile calls to the workspace URL before version 1.1.1, so they fail on Claude Models on Google Cloud (Anthropic managed). The same fault affects Python before 2.3.0, Java before 3.3.0, C# `Anthropic.GoogleCloud` before 1.0.1 and PHP before 1.3.0. Go and Ruby differ. Go before 2.3.0 offers only `client.Beta.UserProfiles`, and Ruby before 2.3.0 raises `NotImplementedError`. Use the latest client or the organization-level base URL.